A consultancy labels its Claude projects by client, and Rafael's Go job runs whenever the firm signs someone new. The job has to check which client names already exist as choices under that label and add the new name if it is missing.

The label is a project tag key, and its choices are the key's values. The Anthropic Go SDK handles them through the beta service `client.Beta.Organization.Apps.ProjectTagKeys.Values`, at /v1/organizations/apps/project_tag_keys/{project_tag_key_id}/values. Both of its methods take the key's ID:

```go
var listParams anthropic.BetaOrganizationAppProjectTagKeyValueListParams
values, err := client.Beta.Organization.Apps.ProjectTagKeys.Values.List(ctx, projectTagKeyID, listParams)

// newParams is a filled-in anthropic.BetaOrganizationAppProjectTagKeyValueNewParams
value, err := client.Beta.Organization.Apps.ProjectTagKeys.Values.New(ctx, projectTagKeyID, newParams)
```

Rafael starts with `List`, a GET that returns `*pagination.PageCursor[anthropic.BetaProjectTagValue]`. If the name is absent, he calls `New`, a POST that returns `*anthropic.BetaProjectTagValue`.